**Base URLs on cloud provider connections in console-managed organizations**

*Q: I manage our organization in Anthropic's Enterprise Admin Console. Can a cloud provider connection for Claude Code have its own base URL? And what does Bedrock in GovCloud do if I leave it out?*

Yes, a connection can have one. Support arrived in Claude Code 2.1.336 (December 3, 2026), which added a base URL on four kinds of connection: Amazon Bedrock, Mantle, Google Cloud's Agent Platform and Microsoft Foundry. The addition was for organizations managed in the Enterprise Admin Console.

On your second question, the same release changed Amazon Bedrock connections in AWS GovCloud that have no base URL to use the FIPS endpoints. That change was also stated for console-managed organizations, and only for the case where the connection has no base URL.